**Tracking the cost of a Claude Managed Agents session**

To see what a session has spent, read its cost in whole US cents at public list rates (`list_cost`) alongside running totals of `input_tokens`, `output_tokens` and `cache_read_input_tokens`, its `active_seconds` and its `server_tool_use` counts. Cache writes appear in a `cache_creation` breakdown with 5-minute and 1-hour entries, and the default cache TTL is 5 minutes. A stream listener receives these numbers as a `session.usage` event just before each idle. Monitoring them stops nothing; only a session budget enforces a cap. In Claude Managed Agents the figures live in the session's `usage` field.